**Images and text in a deployment's initial user message (Anthropic Terraform provider)**

The Anthropic Terraform provider, which is in public beta, manages an Anthropic organization and its Claude Managed Agents resources as code. Its `anthropic_beta_deployments` data source returns deployments in a read-only list called `items`. Each item has `initial_events`, the events sent to each session immediately after creation. One kind of initial event is a `user_message`, whose `content` is an array of content blocks.

A text block is the simplest case. The path `items.initial_events.user_message.content.text` has a single read-only String attribute, also named `text`, which holds the text content.

An image block adds a layer. The read-only block `items.initial_events.user_message.content.image.source` describes where the image comes from, and it does so through three nested attributes: `base64`, `file` and `url`.

The `base64` attribute carries the image itself. It has two read-only strings. The first, `data`, is the Base64-encoded image data. The second, `media_type`, is the MIME type of the image, with "image/png", "image/jpeg", "image/gif" and "image/webp" given as examples.

The other two attributes point to an image held elsewhere, and each has one String. Under `file`, the attribute `file_id` is the ID of a previously uploaded file. Under `url`, the attribute `url` is the URL of the image to fetch.

Written out in full, the values of an image source sit at these paths:

```
items.initial_events.user_message.content.image.source.base64.data
items.initial_events.user_message.content.image.source.base64.media_type
items.initial_events.user_message.content.image.source.file.file_id
items.initial_events.user_message.content.image.source.url.url
```